**Can I scan or sanitize a picture from an MCP tool before the model looks at it?**

Not with the MCP connector, the beta feature that links the Claude Messages API directly to remote Model Context Protocol (MCP) servers. When you enable images with the `mcp-client-2026-11-21` header, an image that a server returns is delivered to Claude first. Your code has no chance to inspect it before then.

This ordering matters because a picture can hold written text designed to steer Claude. That attack is called indirect prompt injection: the instructions arrive through tool output instead of from the user. The safeguard is your choice of servers, so list in `mcp_servers` only the ones you trust.